**Dispatch in Claude Desktop (retired)**

Dispatch in the Claude Desktop app is retired. Anyone who wants to send work from a phone should use Claude Code on mobile in its place. People who used Dispatch and want to save their Dispatch memory and chats can follow the Dispatch help article at https://support.claude.com/en/articles/13947068.